# Design note: a grant-and-removal view built on Compliance API activities

**Goal.** An internal dashboard shows when trust was granted and when it was withdrawn, for two kinds of object in the feed at `GET /v1/compliance/activities`: trusted devices on user accounts and CA certificates on MCP tunnels.

**Device grants.** A row opens on `trusted_device_enrolled`, the activity recorded when a device is enrolled as trusted and can then confirm the user's identity for sensitive actions. The row key is `trusted_device_id` ("tdev_..."). Two columns come from the same record. One stores `enrollment_method`, the way the user confirmed their identity while enrolling, with the values `"oauth"`, `"session"` and `"unspecified"`. The other stores `platform`, the client type behind the enrollment request: `"web_claude_ai"`, `"web_console"`, `"desktop_app"`, `"ios"`, `"android"`, `"claude_in_slack"` or `"unspecified"`.

**Device removals.** `trusted_device_revoked` records removal from the account. The dashboard displays its `reason`, which is `"user_revoked"`, `"superseded"`, `"org_member_removed"` or `"unspecified"`. Records for a removal of several devices at once lack `trusted_device_id`, so they go in a separate list rather than closing a single row.

**Certificates.** For tunnels, `tunnel_certificate_added` opens a row when an inner-TLS CA certificate is added, and `tunnel_certificate_revoked` closes it when the certificate is revoked from the tunnel. The key is the pair `tunnel_id` and `certificate_id`, which both activities include. We rejected `certificate_fingerprint` as a key because it is optional and nullable; it is shown as an extra column when present.

**Display rule.** The value `"unspecified"` is allowed for `enrollment_method`, `platform` and `reason`, so the dashboard shows it as received and does not flag it as an error.